**Q: `autoUpdate` seems to live in two places. Which one wins?**

Claude Code checks three things in order when deciding whether a plugin marketplace auto-updates, and uses the first that applies:

1. `autoUpdate` on the marketplace's `extraKnownMarketplaces` entry in a settings file. That setting declares which marketplaces should exist.
2. `autoUpdate` on its entry in `known_marketplaces.json`, the per-user record under `~/.claude/plugins/` of marketplaces Claude Code has fetched.
3. The default for that marketplace, for example on for `claude-plugins-official`.

So a value in the settings file beats the one in `known_marketplaces.json`. Environment variables such as `DISABLE_AUTOUPDATER=1` turn auto-update off for all marketplaces regardless, unless `FORCE_AUTOUPDATE_PLUGINS=1` is also set.